A developer on a recipe publishing app edits Claude's house-style instructions several times a day. After each upload she copies a new identifier into her test script by hand, and sometimes she forgets and tests stale instructions.

Her instructions are a custom Agent Skill, an uploaded folder of instructions and resources. Updating its files on the Claude API means creating a new version of the Skill, and each version receives an auto-generated ID that looks like `skver_01AbCdEfGhIjKlMnOpQrStUv`. She can skip the copying by setting `"version": "latest"`, which always selects the most recent version. In Python, the `container` value for her Messages request becomes:

```python
container = {
    "skills": [
        {
            "type": "custom",
            "skill_id": "skill_01AbCdEfGhIjKlMnOpQrStUv",
            "version": "latest",
        }
    ]
}
```

When she wants one particular version instead, the `skver_` ID goes in the same `version` field.